**Q: A customer opened their Transcripts and complained that the tool schemas and instructions were gone. Did our setup break something?**

Nothing is broken, because those parts are excluded by design. On Claude Platform, when a customer holds their own bucket with Enterprise Frontier Safeguards (EFS), their Transcripts leave out four things that belong to your platform:

- your system prompt
- your tool definitions
- your MCP server definitions
- your output schemas

What the customer noticed matches that list. This omission is one of the four points to tell a customer when you link a workspace to them, so include it in what you send the next customer who brings a bucket.